**Do we have to push an MDM profile to manage Claude Desktop on our own inference provider?**

No. The Enterprise Admin Console is an alternative to both an MDM profile and a bootstrap server. It manages your organization's Claude Desktop 3P configuration centrally, meaning the settings for a Claude Desktop deployment that sends model requests to your own inference provider. Anthropic hosts that configuration, and your administrators manage it in a browser. You don't deploy the configuration to devices through device management, and you don't run a server to hand it out. Be aware that the console alone doesn't keep a device on your settings, so add any device, network, and provider controls that you want.